Who can alter a Claude Tag Bundle's service credentials, or the domains it allows and blocks, through code? Any existing Enterprise Admin API key with the `write:claude_tag` scope can, provided the request includes the `experimental-claude-tag-2026-10-21` beta header. The capability is in beta and is offered to Claude Enterprise organizations. It arrived on December 22, 2026 as a set of new endpoints in the Claude Tag API.